**Two spellings of one character**

In JSON, `é` and `\u00e9` are the same character, but code that matches raw text sees them as different. A standard parser does not, as this Python check shows:

```python
import json

assert json.loads('"caf\\u00e9"') == "café"
```

This matters when moving from Claude Opus 4.5 or 4.1 to Claude Opus 5.6, which may escape Unicode characters or forward slashes another way. Use a standard JSON parser on each tool call's `input`, named `Input` in C# and Go.